A data scientist who has just moved into a cancer research team must outline, for a Monday meeting, how a raw single-cell file becomes a table of genes that differ between groups of cells. The example workflow in the scvi-tools skill of Anthropic's Bio-Research plugin gives that path in five ordered steps, each with its own script in `scripts/`.

It starts by validating the input data with `validate_adata.py`. Next, `prepare_data.py` prepares the data through quality control and selection of highly variable genes. The third step trains the model with `train_model.py`. After training, `cluster_embed.py` clusters and visualizes the cells, and `differential_expression.py` finishes with differential expression analysis. The order follows the files: training reads `prepared.h5ad`, clustering reads `results/adata_trained.h5ad`, and differential expression reads `results/model` and `results/adata_clustered.h5ad`, writing `results/de.csv`.